A Python project that needs API version 2026-10-21 gets it from the 2.x line of anthropic-sdk-python, Anthropic's Python SDK. Support for that API version first appeared on 2026-10-21 and was marked as breaking, so upgrading from the 1.x line, whose last release before the jump was 1.17.0, crosses a breaking change. The release that introduced it was version 2.0.0.